Seeing what an MCP server's tools are became easier in Claude Code through the `/mcp` view: a detailed server tools display came in 1.0.18, and tool annotations and titles appeared there in 1.0.44. Dropped SSE connections have reconnected automatically since 1.0.18, while `resource_link` tool results have been supported since 1.0.44. Expanding variables in MCP server configuration dates from Claude Code 1.0.48, and MCP server instructions from 1.0.52.